A facilities developer at a hotel group is writing an app to change what appears on conference-room screens, and she wants to know which permissions to request from Zoom. The Zoom plugin for Claude, in the anthropics/knowledge-work-plugins repository, includes a lookup for this in its oauth skill: `partner-built/zoom-plugin/skills/oauth/references/granular-scopes.md`. Under its Zoom Rooms Content heading, a table pairs each Digital Signage library endpoint and each Zoom Rooms background image library endpoint with the granular OAuth scope, meaning the named permission string, that goes with it.

Every scope in that table begins with `zoom_rooms:` and has the same shape:

```
zoom_rooms:<action>:<resource>:<admin|master>
```

For example, `zoom_rooms:read:background_library_folder:admin` has the action `read`, the resource `background_library_folder` and the ending `admin`. She finds her endpoint by name in the left column and copies the scope beside it.